A rejected trigger creates no session, so its evidence has to live somewhere else. Claude Managed Agents (beta) handles this by logging each trigger attempt of a deployment, successes and failures alike, in an object separate from the session lifecycle. Failures carry an `error` whose `type` names the reason, such as `environment_archived_error`, while successes point to the new session through `session_id`. These objects are deployment runs, and their IDs start with `drun_`.